A freelance photographer named Tom had several clients who were late paying him. He liked the idea of help with following up, but he did not want a message going out under his name that he hadn't seen.

Claude for Small Business, Anthropic's package of connectors and ready-to-run workflows, lists chasing invoices among its example jobs, together with planning payroll and closing the month. Its rule on control answers Tom's worry: "You approve before anything sends, posts, or pays." A reminder to a client would therefore wait for his approval, and the same condition applies to anything posted or paid in the payroll and month-end jobs.

To use it, Tom toggles the package on in Claude Cowork, connects tools such as Intuit QuickBooks and PayPal, and picks chasing invoices as the job.